**Claude Code printed `/ship didn't start:` followed by some more text. Is there one standard fix for that error?**

There isn't a single fix, because the words after the colon are the part that tells you what to check. That applies to both pull request commands in Claude Code: `/ship didn't start:` and `/steward didn't start:` are each followed by the specific thing to look at. Plan mode is one example. If your session is in plan mode, leave it and then run the command again. For anything else, read the remainder of the message and check what it points to.